GA4 Skills by Automations.app is a plugin listed on the Claude marketplace. It offers a set of read-only skills for working with Google Analytics 4, usually shortened to GA4. The plugin is made by Automations.app, and its listing describes the skills as independent: they are not created or endorsed by Google.